`chunk_by_section` is a Python helper function belonging to the Claude Academy course "Building with the Claude API". It takes the text of a document and splits it into logical sections, called chunks. The course uses it in step 1 of its retrieval-augmented generation (RAG) implementation, right after reading the sample file report.md:

```python
with open("./report.md", "r") as f:
    text = f.read()

chunks = chunk_by_section(text)
```